Handling client tools by hand in the Claude API means finding Claude's `tool_use` block, running the function in the application, and building a second request with a `tool_result`. A developer who would rather not write those steps can hand them to the SDK, which executes the tools and returns their output to Claude on its own. That SDK feature is the tool runner.